**The advisor's reply is encrypted. Should I strip it from history?**

*I'm new to this. I set `claude-opus-5-6` as the advisor in the Claude Messages API and got back unreadable `encrypted_content`. Is there any point sending it on the next turn?*

Yes, send it back exactly as you received it. With the advisor tool (beta), where an executor model asks a stronger advisor model for guidance, later requests should carry the full assistant content, `advisor_tool_result` blocks included and unmodified.

What you're seeing is the `advisor_redacted_result` variant, which `claude-opus-5-6` returns. On your next request the server decrypts it and renders the advice into the executor's prompt, so the block is useful even though you can't read it. The round-trip procedure doesn't depend on the advisor model: plaintext `advisor_result` blocks go back verbatim too.